**How to tell which Claude offering on Google Cloud your code uses**

Claude is available through Google Cloud as Claude Models on Google Cloud (Anthropic managed) and as Claude Models on Google Cloud (Google managed). One value that you already have is enough to identify yours.

**Check the request host.** Traffic to `claude.googleapis.com` belongs to the Anthropic managed offering. Such a URL carries your workspace ID and finishes with a Claude API path, for example `.../invoke/v1/messages`.

Traffic to an Agent Platform host belongs to the Google managed offering. Agent Platform is the Google Cloud service in which Google operates the Claude models, and its hosts are these:

- `aiplatform.googleapis.com`
- `aiplatform.us.rep.googleapis.com`
- `aiplatform.eu.rep.googleapis.com`
- `{region}-aiplatform.googleapis.com`

The path on those hosts includes `.../publishers/anthropic/models/{model}`, and the URL closes with `:rawPredict` or `:streamRawPredict`.

**Check the SDK client.** Both offerings use the Anthropic SDK for your language, so the client name is what separates them. Search the codebase for `GoogleCloud`. A client with that string in its name, such as `AnthropicGoogleCloud`, means Anthropic managed. Then search for `Vertex`. A client such as `AnthropicVertex` means Google managed. In Go, both strings are all lowercase: look for `googlecloud.NewClient()` or `vertex.WithGoogleAuth()`.

**Rule out the third case.** If the requests go to `api.anthropic.com` and authenticate with an API key, neither Google Cloud offering is in use. Those calls can be moved from the existing Anthropic organization to Claude Models on Google Cloud (Anthropic managed).